**Getting Claude Code's sandbox running again**

A restart of Claude Code is enough to bring Bash sandboxing back after the message `Sandboxing is disabled for the rest of this session`. In other cases the reason has to be fixed before restarting, which applies when `/status` reports `Sandbox not running` or when `/sandbox` offers nothing but the **Dependencies** tab. Switching to WSL2 is the step required by `Sandboxing requires WSL2` and by `Sandboxing needs WSL2`.